"We've got to educate the educators" names the task that gets forgotten when discussion of AI in education concentrates on students, in the view of the executive who led Syracuse University's Claude rollout. His point was that attention goes so heavily to students that faculty's own need to learn is missed. The speaker was Jeff Rubin, Syracuse's Senior Vice President and Chief Digital Officer, interviewed by Anthropic.